How does Claude Platform know whom to charge when a sandbox calls `/v1/messages` with neither an `anthropic-user-profile-id` header nor `billing_policy`? In Linked billing (beta), the credential settles it. On that endpoint and on `/v1/chat/completions`, both extras are unnecessary when the request authenticates with the linked customer's OAuth access token, which alone bills that customer.